**Q: Our repo has a REVIEW.md with the team's review rules. Does running `/code-review` locally in Claude Code pay any attention to it?**

Yes, from Claude Code 2.1.333 (November 30, 2026). That release added REVIEW.md support to the `/code-review` command, so local reviews began following the file.

Two details decide which file counts. It is the REVIEW.md at the root of the repository, and it is the copy on the repository's default branch. If you are drafting new review rules on a feature branch, get them onto the default branch for local reviews to follow them. To confirm that your installed version is 2.1.333 or later, run:

```
claude --version
```